The "Advancing Claude for Financial Services" webinar, available on demand on claude.com, offers firsthand perspectives from Anthropic's leadership on the future of AI in financial services. Alongside them, executives from leading financial institutions and Anthropic partners share their experiences of adopting AI. The outside companies represented among its featured speakers are Moody's, RBC Capital Markets, The Carlyle Group and Amwins.